**Q: We're on Enterprise, so I assume Claude Code's cloud scheduled tasks are GA for us and the API won't shift under our feet. Correct?**

No. Cloud scheduled tasks in Claude Code (formerly routines) are in research preview, and that includes Enterprise plans. Their behavior, limits, and API surface may change, so allow for that in anything you build on them.

You may be thinking of a different kind of task. On Enterprise plans with Chat and Cowork unified turned on, cloud scheduled tasks in claude.ai chat and Claude Cowork are generally available. That status covers chat and Cowork under that setting, and the Claude Code kind remains a preview.